**A tool handler that never fires**

Code that runs tools only after the session has gone idle can leave a call unanswered indefinitely. This happens in Claude Managed Agents sessions created with `async_tools={"type": "enabled"}`, where other work may still be able to proceed and the status therefore remains `running`. The fix is to move the trigger: respond to every call when its tool-use event appears. The signals to stop depending on are the `session.status_idle` event and its webhook counterpart, `session.status_idled`, because either might never come for that call.